A firmware developer has a feature that is switched off, yet its parser still handles incoming data before anyone checks the switch. He also has an unused debug endpoint with no switch at all. He wants fixes small enough to get merged.

Stage 1 (Default Attack Surface Reduction) of the attack-surface-analysis skill in the Claude Security plugin for Claude Code covers both cases when designing gates, the changes that make unused code unreachable. An ordering bug is fixed at the ordering itself: check whether the input type is enabled by configuration before any parsing or verification. Otherwise the stage calls for the platform's smallest native always-on mechanisms: an existing option, a new option that defaults to off where the component has none, a build flag, or a server rule. Custom frameworks are to be resisted, because a smaller gate is easier to review and adopt.